**Making a Zoom Layers layout run efficiently**

Fewer, batched draw calls and a complex background flattened into one canvas ImageData are two recommended practices for a custom Zoom layout. Others include clearing elements that are no longer used so their resources are freed, holding zIndex values between 0 and 10, and driving animation with `requestAnimationFrame`. Since `drawImage()` lacks direct HiDPI support, a full-screen image is handled by tiling the screen. Testing on lower-end hardware completes the set. These are the performance tips for the Zoom Apps SDK Layers API given in the Zoom plugin's Layers API reference.